Before a rollout, a cloud architect at a logistics company is drawing a data-flow chart and wants to know which box email text lands in. The company is choosing between Amazon Bedrock and Microsoft Foundry for running Claude for Outlook, Anthropic's Outlook add-in.

When the add-in connects through a third-party platform, the prompt goes only to the inference endpoint that was configured, which is the service that runs the model. That can be Amazon Bedrock, Vertex AI, Microsoft Foundry, or an LLM gateway. The two candidates differ, though. On Amazon Bedrock, on Vertex AI, or on a gateway that routes to them, no mailbox content reaches Anthropic. On Microsoft Foundry, Anthropic operates the Claude models and processes prompts as an independent processor for Microsoft. The architect therefore leaves Anthropic off the Bedrock version of the chart and includes it on the Foundry version.